**I'm new to administering our Claude Enterprise account, and we have Zero Data Retention for Claude Code. I read that artifacts are available to us now, but my team doesn't see them. Am I right that somebody has to switch them on?**

Yes. In a Claude Enterprise organization with Zero Data Retention (ZDR) for Claude Code, artifacts stay off until an Owner turns them on. The setting is in Organization settings > Artifacts. If you hold the Owner role, you can make the change there; otherwise, ask someone who does. Before enabling it, note Anthropic's warning that ZDR doesn't cover artifacts, and check that they fit your organization's data policies.